A reviewer and a test writer join a Claude Managed Agents (beta) session without their IDs being passed when it starts. They were declared earlier, in the `multiagent` field of the coordinator that delegates to them, and the platform reads the roster from there. Starting the team takes the coordinator's ID and an environment, plus a `budget` if the coordinator has dynamic workflows on (the default for type `multiagent_20261001`). In the Python SDK that call is `client.beta.sessions.create(agent=orchestrator.id, environment_id=env.id, ...)`.